A QA engineer has Claude Code start his test suite in the background and report back. His script sometimes captures only a brief closing remark, and the fuller answer that Claude gave first is nowhere in the log.

In `claude -p --output-format json` output, the `result` field holds only the last turn's text. When background work starts another turn, that text can be just a short follow-up. In Claude Code v2.1.353 or later, Claude's earlier answers are in the `earlier_results` array, as strings, oldest first. The array is included only when Claude answered in an earlier turn.

This command uses jq to print the earlier answers and then the last turn's text:

```bash
claude -p "Run the test suite in the background and report the result" \
  --allowedTools "Bash" \
  --output-format json \
 | jq -r '.earlier_results[]?, .result'
```